"Claude on call" is the first use case covered in Anthropic's Claude Tag guide for startups (November 13, 2026). Its example Slack channels are #on-call, #alerts-ci, #deploy-watch and #support-escalations. The example connectors are GitHub, GitLab, Sentry, dbt, PagerDuty, Linear, Datadog, Jira, Grafana and incident.io. For threads and routines, the guide suggests incident response, a morning incident digest, a Monday on-call handoff, a daily health summary and an hourly incident recap.